When a designed binder has an Asn-Gly, Asn-Ser, Asp-Gly or Asp-Ser site in its predicted interface, chemical modification at that site is a risk to binding itself, so it belongs first in line for stress testing or should be removed early, while redesign is cheap. Among public reference proteins such placement was uncommon: 4 of 31 sites (13%) lay in the interface across the 15 references with a structure bound to a partner. The count and the guidance appear in the binder-gauntlet back-tests page of Anthropic's anthropics/life-sciences repository.